# Worked example: a periodic access check with a narrow scope

A team wiki offers signing in with Claude (a Beta Service) as a public client, meaning that it sends `client_id` and no client assertion. Jonas approved `openid email profile offline_access`. Because that sign-in included `offline_access`, the token response contained `refresh_token` and `refresh_token_expires_in`, the seconds until that token expires. Without `offline_access`, both fields would have been missing.

**Step 1: check access.** The wiki wants a current ID token to confirm that Jonas's access hasn't ended. It sends a token request to `https://auth.claude.com/v1/oauth/token` with these parameters:

| Parameter | Value |
| --- | --- |
| `grant_type` | `refresh_token` |
| `refresh_token` | the stored token |
| `client_id` | the wiki's client ID |
| `scope` | `openid offline_access` |

A narrower `scope` is allowed as long as it names only scopes that Jonas approved. Keeping `openid` matters, since `id_token` comes back only when `scope` includes it.

**Step 2: validate.** The ID token is a signed JWT, and the wiki validates it before reading its claims. A token from a refresh carries fewer claims than one from a sign-in: `nonce`, `auth_time`, `email_verified`, and `amr` are gone, and the wiki doesn't check `nonce`. If the wiki was switched from ES256 to RS256 in the Claude Console after Jonas signed in, and the switch has taken effect, this refreshed token is signed with RS256.

**Step 3: widen again.** A week later the wiki wants Jonas's current email address. It refreshes with the newest `refresh_token` and leaves out `scope`. The response covers every scope that Jonas approved and that is still turned on for the app, despite the narrower request in step 1.